Asking a colleague to chat with Claude and watching the server log was how a developer at a plant nursery wholesaler planned to check that her new approval service was wired up. There is a more direct check.

Her service is an AI security server for Inference hooks, the Claude Enterprise-only feature in which Anthropic calls an organization's HTTPS endpoint for an allow or deny verdict. Once the server is exposed at a public `https://` URL, her administrator sets that URL as the endpoint and runs **Test connection**. The result reports the verdict that her server sent back. For a starter that always replies `{"action": "allow"}`, it shows the allow verdict, which confirms that a request went out from Anthropic and an answer returned.

A passing test says nothing about signatures. An allow-all starter accepts unsigned requests too, so verification comes before enforcement.